To find out which slash commands came with a role's plugin in Claude Cowork, a user only has to type `/`. The commands shown are those the plugin installed, a plugin being the bundle of skills, connectors, and slash commands built for a given role. This is a handy step when starting a first task after finishing the guided setup.